**Getting missing Microsoft 365 permissions approved, with or without admin rights**

Once the permission check on a Team or Enterprise plan has shown what Claude's Microsoft 365 connector is missing, the next move depends on who ran it. Someone without Microsoft administrator rights needs a message to pass to their administrator, and **Copy link** copies one. A Microsoft administrator can accept the permissions personally through **Continue to Microsoft Entra**. Tool limits chosen during the check are saved either way. Claude may not reflect the approval for a few minutes; another run of **Test permissions** shows whether it has come through.